**Question:** On Argo CD, I stopped our compromised Claude Enterprise MCP tunnel stack, and the final check shows finished `mcp-tunnel-cert-renew` pods plus a gateway pod. Which ones are a problem?

**Answer:** The gateway pod is. After the stop commands, this check should list no tunnel pods beyond two exceptions:

```bash
kubectl -n mcp-tunnel get pods
```

- `mcp-tunnel-setup` pods from a failed setup Job may remain until you delete the stored credentials.
- With Argo CD, finished pods of the `mcp-tunnel-cert-renew` CronJob may remain.

Your finished renewal pods fall under the second exception. Because any other tunnel pod means the stop commands must be repeated, run them again, leaving out `helm uninstall` on Argo CD and keeping automated sync off.